**We have a Slack channel with an outside agency. I mention @Claude there and get nothing, not even an error. Shouldn't it at least tell me why?**

Not in this case. A channel shared with another company is a Slack Connect channel, and Claude Tag is off in those channels by default. It also posts no notice there, so a mention is met with complete silence.

An Owner or a Claude Tag admin can turn Claude on for Slack Connect channels, so ask one of them. If they've already switched it on and Claude still doesn't answer, your admin can check the cases listed alongside that setting. In the meantime, you can mention Claude in an internal channel that belongs to a single workspace, or in a DM.